**How can I tell whether Code Mode is actually running in my Claude Code session?**

Look near the top of the session. Code Mode, the experimental feature in which Claude writes JavaScript to make its tool calls, announces itself with this line:

```text
Code Mode (experimental) is on · this session can be resumed only with Code Mode on
```

Setting `CLAUDE_CODE_EXPERIMENTAL_CODE_MODE` to `1` isn't the only step the first time. Before your first Code Mode session, Claude Code asks for confirmation, and you need to choose **Yes, turn on Code Mode**. Once you've confirmed, the `is on` line is the sign to rely on. A line saying that Code Mode will be on after you quit and start again means the current session still uses the ordinary tools.